**Glossary: optional inputs to a Claude Managed Agents session**

A session is a running instance of a pre-created agent, started with `client.beta.sessions.create()`. Its tools execute in an isolated container. The terms below are optional fields of that call.

**`async_tools`.** An object, `{type: "enabled"}`, that lets the agent carry on working and reading messages while its tool calls are still running. Omitting it leaves the feature off. It is accepted only at creation, so an existing session cannot be switched over. Setting it on new sessions is recommended, but it alters how the client answers calls, so the client code has to be prepared for that first.

**`initial_events`.** An ordered list of events sent as part of creation, replacing a separate first send. A non-empty list starts the agent loop in the same call, and the session is created directly in `running` status. Only `user.message` and `user.define_outcome` are accepted, up to 50 events. In Python:

```python
session = client.beta.sessions.create(
    agent=AGENT_ID,
    environment_id=ENVIRONMENT_ID,
    async_tools={"type": "enabled"},
    initial_events=[
        {"type": "user.message", "content": [{"type": "text", "text": "List the failing tests."}]},
    ],
)
```

**`resources`.** An array of files, GitHub repositories or memory stores that are attached to the container when it starts. Memory stores carry a restriction: `resources.add()` cannot attach one later, so a session that needs one must list it at creation.

**`vault_ids`.** An array of vault IDs, each beginning with `vlt_`. A vault supplies two kinds of credential: MCP credentials, which refresh automatically, and `environment_variable` secrets, which are substituted at egress. The field is create-only, and the API rejects a session update request that sets it.